**Three checks that don't need an LLM**

A check that must finish in under 50ms with simple logic where performance is critical, a call to an outside tool like a security scanner that answers yes or no, and a test that is purely mathematical or deterministic have something in common in Claude Code plugin development. The plugin-dev hook migration guide says these three should not be converted to prompt-based hooks, which rely on LLM reasoning. For them it recommends keeping command hooks, the kind that execute a script.